`PATHS: 0` is the last line that a patch reviewer in the Claude Security plugin for Claude Code writes when it finds no attack path, and no numbered line appears above it. The plugin's patch review brief requires every reply to end with a `PATHS:` line, which counts the attack paths found, with one exception. If the `STAGED` command is refused before the script runs, the reviewer has not seen the change. It then gives no `PATHS:` line and says that the call was refused.